Developers building on the Claude API who want to know whether a prompt is getting better can follow a five-stage loop: write a first draft, assemble test inputs, send those inputs to Claude, have a grader score what comes back, then revise the draft and run everything again. In order, the stages are called Draft a Prompt, Create an Eval Dataset, Feed Through Claude, Feed Through a Grader, and Change Prompt and Repeat. Together they make up a typical prompt evaluation (eval) workflow.